**We publish plugins with the `ant` CLI in CI. Is there a flag to disable its retries so we never double-upload?**

The `ant` CLI has no option that turns retries off. Like the SDK by default, it resends failed requests, so one Plugins API upload can go out up to three times while you see only the last response. A final `429`, or a `409` with no `error_code`, can hide an earlier attempt that was stored, so check for it before you resend.

For one request per call, upload with an SDK client whose retry setting is `0`. The setting is `max_retries`, named `maxRetries` in TypeScript and PHP, `.maxRetries()` in Java, `MaxRetries` in C#, and `option.WithMaxRetries()` in Go.